Code Review credits were an offer that Anthropic announced along with the general availability of Code Review, its review feature enabled in Claude Code settings. The credits amount to at least $10,000 and were offered to eligible Claude Enterprise organizations that claim them by January 15, 2027. Once claimed, they expire after 30 days. Anthropic notes that terms apply.